A workload authorization grant, in self-hosted Claude Managed Agents, is a short-lived JSON Web Token (JWT) signed by your server. It identifies the agent, not a user. After signing it, the server trades the grant at the authorization server that protects the MCP server and receives an OAuth access token for that agent. Grants are in beta.